**Making a conversation available on a second machine**

A user who starts a conversation on one computer and expects to find it on another needs the application to move the data. There are two approaches: synchronize the transcript files, or index the session IDs and messages into a store that the application runs itself. The reason is that the Claude Agent SDK keeps session transcripts on the local disk, and its session functions, like Python's `list_sessions()`, are file operations on `~/.claude/projects/`.